**Design note: isolating parallel Claude Code sessions with worktrees**

*Problem.* Our team wants several Claude Code agents working on one codebase at the same time. Two sessions that edit the same files end up in conflict, so sharing a single file tree is unsafe.

*Decision.* Each parallel session runs in its own worktree. A worktree gives the session an independent file tree, which means one agent cannot clobber the changes of another. A session starts in a new worktree when the worktree is given a name at launch:

```
claude --worktree feature-auth
```

*Local files.* Some files are needed in every worktree but should stay out of version control, such as an environment variable file or a local config. For these we keep a `.worktreeinclude` file at the repo root. It lists git-ignored files, and Claude Code copies the listed files into each worktree. The files stay uncommitted while every session still has them available.

*Cleanup.* When a session that runs in a worktree exits and the worktree is clean, Claude Code removes the worktree automatically. There is one exception: if the user named the session, Claude asks before removing it. Developers who name their sessions should expect that question at exit, and those who don't should expect a clean worktree to be gone afterward.